**Q: Bad API key on the Claude API. Same exception name in every SDK?**

No. An invalid key produces HTTP 401, and the Anthropic SDKs give it four different names:

| SDK | Class for 401 |
|---|---|
| Python, TypeScript, Ruby | `AuthenticationError` |
| PHP | `AuthenticationException` |
| Java | `UnauthorizedException` |
| C# | `AnthropicUnauthorizedException` |

Java and C# take their wording from "Unauthorized", while the other four use "Authentication". Java and PHP share class names for most statuses, but 401 is a case where they part ways. A 401 is not retryable. If no credential is configured at all, the Python and TypeScript SDKs fail before sending the request, so there is no 401 to catch.